**Q: I've been treating "ZDR eligible" as shorthand for "covered by our BAA". Any reason not to?**

Yes, they're different things. Zero data retention (ZDR) eligibility doesn't mean a Claude API feature is covered under your Business Associate Agreement (BAA). The web fetch tool shows the gap: it's marked "Yes" for ZDR and "No" for HIPAA, and Anthropic's HIPAA Implementation Guide lists it as not covered.

A ZDR arrangement doesn't block such a feature, so a web fetch request that succeeds proves nothing about coverage. Before sending protected health information (PHI) through any feature, check the HIPAA Implementation Guide at `trust.anthropic.com/resources`, not only the feature eligibility tables. Your signed BAA remains the official record of which features are covered.